An organization that wants to see its past Claude token consumption and spend split by model, workspace, API key, or the user or service account that sent each request can query those breakdowns through an API. Teams in a Claude Console organization will find the data similar to the Console's Usage page and Cost page. The interface that returns it is the Usage and Cost Analytics API, currently in beta.